List Connector Request Requesters, part of the Claude API's beta Connectors API for Claude Enterprise organizations (excluding those with HIPAA readiness enabled), produces one entry per request, not one per person. A member who asked for the same directory connector again after a decision therefore appears once for each request. Only requests from current members of the organization are listed. If no current member has asked for the connector named in the path, the endpoint responds with `404`.